**Q: We don't use an alternatives platform at all. Am I right that the `/pre-meeting` prep doc just stays silent about it, with no "pending" flag?**

Yes. The `/pre-meeting` skill in Anthropic's Claude for Financial Advisors plugin treats the held-away alts check as optional, and its absence isn't a gap. When no alts platform is read in the check, Claude is told to omit the held-away alts line entirely, with no "pending" marker and no sentence saying that no platform is connected. The same applies in a second case: when the only connected alts platform is one whose holdings the prep doc already reads, the check reads nothing extra and the line is left out.